**Why scaling to the long edge predicts the wrong size**

Shrinking a 1920x1080 screenshot until its long side reaches 1568 px gives 1568x882, yet Claude models on the standard tier (all models other than Claude 4.7 and later) process it at 1456x819. The edge-only result costs 1792 visual tokens under the formula `ceil(width / 28) * ceil(height / 28)`, above that tier's maximum of 1568. The Claude API keeps the aspect ratio and chooses the biggest size satisfying both the edge cap and the token cap. With typical photos and screenshots, the binding constraint is the visual-token limit, so compute the size.